**Q: Most mornings I just want a rundown of who's coming in and when. What would I see from the GoHighLevel appointment plugin, and how far ahead does it look?**

That rundown comes from `show-schedule`, a skill in the Appointment Booking for GoHighLevel plugin from MakeBox. It shows the GoHighLevel calendar for today, tomorrow or this week, which are the three ranges its description names. The view includes each visit along with the customer, the time and the status. The skill is meant for questions like "what is on my calendar", as well as requests for "my schedule" or "my appointments or bookings".